A developer building a report generator had desktop automation working, then gave Claude shell and file-editing tools too. Now runs end early: Claude asks for a shell command and the program exits as though finished.

The cause lies in the simple Python agent loop for the computer use tool, which assumes `tools` declares only `computer_toolset_20260801`:

```python
tool_results = process_tool_calls(response)
if not tool_results:
    return messages  # No more tool use; task complete
```

The `process_tool_calls` helper answers only computer use member calls, the blocks carrying `"toolset_name": "computer"`. The loop treats a turn with no answered calls as complete, so a turn containing only a bash request stops it.

When the bash tool (`bash_20250124`) or text editor tool (`text_editor_20250728`) is also declared, the application must dispatch those `tool_use` blocks in the same pass, so that their results join the computer results in the next user message.